An operator of a warehouse-scheduling agent wants to move its model calls to the Claude in Amazon Bedrock (`bedrock-mantle`) endpoint. The agent runs on a self-hosted Claude Managed Agents server with the `bedrock` provider, and he needs to know whether the AWS role's current permissions carry over.

The `bedrock`-only setting `inference.api` (`CMA_INFERENCE__API`) picks the Amazon Bedrock API that carries the calls. The default is `invoke_model`, and `messages` selects the `bedrock-mantle` endpoint:

```yaml
inference:
  provider: bedrock
  api: messages
```

The permissions differ. With `messages`, the server's AWS role needs `bedrock-mantle:CreateInference` in place of `bedrock:InvokeModel` and `bedrock:InvokeModelWithResponseStream`. He updates the role along with the settings file and then restarts the servers.

The switch also changes the default of `inference.model_id_prefix`, the text placed before each model ID, from `us.anthropic.` to `anthropic.`.